**Usage telemetry and error reports in the Claude Science desktop app**

Usage telemetry and error reports are sent to Anthropic by the Claude Science desktop app. They carry app, device, and timing data, and telemetry events also include account and organization identifiers. They contain no conversation content, no file contents, and no file names. A device setting turns them off, and the same setting turns off feedback.